**New trust checks for submodules and VS Code chats**

Aiko maintains a firmware project that pulls in a vendor's driver as a git submodule. One morning Claude paused to ask permission before working in a worktree of that driver repository. Later, a chat in VS Code wouldn't start from her home folder.

Both came from Claude Code 2.1.341 (December 9, 2026). The release changed Claude to ask before it uses a worktree of another repository, such as a submodule, that the user hasn't trusted. It also changed chats in VS Code to start only in folders that the user trusts, and the home folder is included in that rule.

Aiko can answer the worktree question when it appears. To chat from her home folder in VS Code, she has to trust that folder first, or open a folder that she already trusts.